Least privilege is a habit for the engineer behind a community-theater ticketing bot, so every permission she writes names one exact resource. Her setup script on Claude Platform on AWS still cannot make a new workspace or list the existing ones, although both actions appear in its IAM policy next to a workspace ARN (the AWS identifier of a single workspace).

The ARN is the cause. `CreateWorkspace` and `ListWorkspaces` operate on the account as a whole, and naming a workspace ARN on them has no effect. Both need the wildcard resource:

```json
{
  "Effect": "Allow",
  "Action": [
    "aws-external-anthropic:CreateWorkspace",
    "aws-external-anthropic:ListWorkspaces"
  ],
  "Resource": "*"
}
```

Her workspace-level permissions, such as `CreateInference`, can stay in their own statement tied to the ARN, with this statement added beside them.